**Why the model change comes last when you need zero data retention**

For Claude Code on Google Cloud's Agent Platform (formerly Vertex AI), the account team's confirmation precedes the model switch. A project with Cyber Verification Program access first consults its account team. Next, data sharing and **Enable advanced AI capabilities** both go off, in each location used and for each model the sessions touch: Claude Opus 5.5 plus others like auto mode's classifier model. The Anthropic account team then confirms zero data retention is in effect for all of them. Only afterward is the model set to `claude-opus-5-5`, where it stays until the team confirms the project can use Claude Opus 5.6 with zero data retention.